**Workspaces, the Cost page, and AWS billing tools on Claude Platform on AWS**

Workspaces on Claude Platform on AWS collect usage, quotas, cost, files, batches, and Skills. Because each workspace is bound to one AWS region, this roll-up gives the Claude Console its per-region breakdowns. The Console's **Cost** page divides costs by model and by workspace. On the AWS side, Cost Explorer presents the aggregated Claude Consumption Unit (CCU) line item, and invoicing is managed by AWS Marketplace.